# Choosing an extension mechanism in early Claude Code 2.0

Between late September and mid-October 2025, Claude Code gained several ways to extend what Claude could do. This guide matches a need to the mechanism and to the release that introduced it.

**Claude should run slash commands that you wrote.** The SlashCommand tool, added in 1.0.123 (September 23, 2025), enabled Claude to invoke the user's slash commands.

**A tool call needs its input changed before it runs.** PreToolUse hooks, which are hooks attached to the moment before a tool is used, became able to modify tool inputs in 2.0.10 (October 8, 2025).

**Several extensions should come from a marketplace.** The plugin system, released in 2.0.12 (October 9, 2025), extended Claude Code with custom commands, agents, hooks and MCP servers obtained from marketplaces. Management went through `/plugin install`, `/plugin enable/disable` and `/plugin marketplace`. An author could check a plugin's structure and configuration with `/plugin validate`, and a team could configure plugins at the repository level with `extraKnownMarketplaces`.

**Searching the codebase uses up too much context.** A subagent is a helper agent that takes on part of the work. The Explore subagent, introduced in 2.0.17 (October 15, 2025), was powered by Haiku and searched through the codebase efficiently in order to save context. Subagents of your own could be added dynamically with the `--agents` flag, which dated from 2.0.0 (September 29, 2025).

**You want to use Claude Skills.** Support for Claude Skills reached Claude Code in 2.0.20 (October 16, 2025), one week after plugins.